**Where to place block and context fields for a typed command in Claude Code**

A Claude Code hook that refuses a slash command and explains the refusal writes `decision` and `reason` as top-level keys of its JSON output. Extra text for Claude is nested one level down, as `additionalContext` within the `hookSpecificOutput` object. That object also names the event in `hookEventName`, which for commands expanding into prompts is `UserPromptExpansion`.

```json
{"decision": "block", "reason": "This slash command is not available", "hookSpecificOutput": {"hookEventName": "UserPromptExpansion", "additionalContext": "Additional context for this expansion"}}
```